The connection test in Claude Desktop on third-party (3P) can pass even when the LLM gateway doesn't send its intermediate certificate. The app is able to fetch an intermediate certificate itself, but Claude Code can't. As a result, a successful test doesn't rule out a missing intermediate, and sessions in the Claude tab may still fail with `SSL certificate verification failed (UNABLE_TO_VERIFY_LEAF_SIGNATURE)`.